Once the final wording is saved in an Agent Skill's `SKILL.md`, the author still needs to see that the agent reaches for the skill on relevant tasks and leaves it alone on others. The fastest way to confirm this is to type a few prompts manually as a sanity check of the new `description`. Most agent clients expose execution logs, tool call histories or verbose output that show which skills were consulted during a run, so the outcome of each prompt can be read from there.